Diners chatting with a restaurant's wine-pairing assistant ask one short follow-up after another. The developer worries that because the request body differs every time, the cellar list and the search functions must be processed from scratch on each call.

With prompt caching on the Claude Messages API, a longer conversation does not count against earlier content. The assistant's requests to `claude-opus-5-6` can carry four breakpoints, each written as `"cache_control": {"type": "ephemeral"}`: on the last tool definition, on the system instructions, on the RAG documents (the retrieved cellar notes) and on the final user message. When a request within the cache lifetime appends a new turn, all four cached segments are reused.

The condition is that nothing earlier was changed. Rewording an instruction, swapping a cellar note or rewriting an old turn invalidates that segment and everything following it. The default cache lifetime is 5 minutes.